**Writing the checklist pattern in an Agent Skill**

The checklist pattern in an Agent Skill's instructions has three parts. An instruction tells Claude to copy the list, a code block holds the unchecked items, and each step then gets a bold heading with its directions. The excerpt below shows the first two items and the first heading of a research synthesis workflow:

````markdown
Copy this checklist and track your progress:

```
Research Progress:
- [ ] Step 1: Read all source documents
- [ ] Step 2: Identify key themes
```

**Step 1: Read all source documents**

Review each document in the `sources/` directory. Note the main arguments and supporting evidence.
````